**Where do I find Anthropic's trust and safety information for the Claude Science desktop app we used to run?**

Anthropic points to two places. One is the Anthropic Trust Center at trust.anthropic.com, and the other is the Transparency Hub at anthropic.com/transparency. Both are listed as the places to find more trust and safety information for the Claude Science desktop app. The standalone app is no longer available: access ended on December 16, 2026, or January 8, 2027 for Enterprise, and Claude Science is now in Claude. Reporting a security vulnerability is a separate process, handled through HackerOne.